**`output_format` (deprecated)**

`output_format` is an optional body parameter of the Claude API's beta `POST /v1/messages/count_tokens` endpoint. It takes a `BetaJSONOutputFormat` or null, a schema that specifies the format of Claude's responses for structured outputs. The parameter is deprecated and will be removed in a future release. Its replacement is `output_config.format`, the `format` field nested inside the `output_config` object, which holds a `type` of `"json_schema"` and a `schema`.